CI failures caused by formatting can be prevented by running the formatter whenever Claude Code writes or edits a file. The configuration needs a shell command, here `bun run format || true`, declared with `"type": "command"`, and a matcher of `Write|Edit` that ties it to those two tools. Both sit under a hook, which is logic executed deterministically at a lifecycle event, and the event is `PostToolUse`:

```
"PostToolUse": [
  {
    "matcher": "Write|Edit",
    "hooks": [{ "type": "command", "command": "bun run format || true" }]
  }
]
```